**Q: I'm trying out Threads with the Claude Messages API, and I got back something saying my request is unsupported. How do I find out what it objected to, and what should my code do next?**

That error is described by the `ThreadUnsupportedRequestErrorDetails` object, whose `error_code` is `"thread_unsupported_request"`. Look at its `unsupported` array. Each entry names a request field or an organization setting that Threads do not support.

```json
{
  "error_code": "thread_unsupported_request",
  "unsupported": ["cache_control"]
}
```

The array is optional and nullable, so your code has to cope when it is missing or `null`. For an entry that your client has never seen, the Messages API reference gives this instruction: "On a value you do not recognize, send the full conversation without `thread`."